The Claude Admin API's role update, `POST /v1/organizations/users/{user_id}`, refuses to touch administrative roles in a Claude Enterprise organization. Those roles are `owner`, `membership_admin` and `primary_owner`. Targeting a member who holds one of them yields a 400, and so does trying to assign one, because they are handled in claude.ai organization settings. A third case concerns identity providers: when the organization's identity provider manages roles through advanced SSO (single sign-on) or advanced SCIM provisioning, role updates through this endpoint also fail with 400.